A publicly available employee count works as well as revenue, valuation or funding raised, provided you cite its source; Anthropic wants at least one such figure. It also wants your legal name and addresses, where and when the company was registered and under what number, and its majority owner along with any ownership record. If your identity isn't yet verified in the Verification Portal, add a government ID and a selfie. Because Legal, Finance and other teams hold most of this, request it early for the Enterprise Frontier Safeguards (beta) application.